By default, a scripted ultrareview (Claude Code's research preview cloud review, run as `claude ultrareview`) leaves no comment on the pull request. That default is `--no-post`, and it wins if you supply the opposite flag alongside it. To publish the findings as a single plain comment under your own GitHub account, the target has to be a pull request on `github.com`; elsewhere the request is ignored, with a message saying so. Either flag requires Claude Code v2.1.227 or later, and the one that publishes is `--post`.